Canceling a message batch and deleting it are authorized separately on Claude Platform on AWS. The cancel route, `POST /v1/messages/batches/{id}/cancel`, needs the IAM action `CancelBatchInference`, whereas `DELETE /v1/messages/batches/{id}` needs `DeleteBatchInference`. Submitting a batch through `POST /v1/messages/batches` depends on `CreateBatchInference`, and enumerating batches through `GET /v1/messages/batches` depends on `ListBatchInferences`, the one name in the group with a plural noun. Reading an individual batch falls to the fifth action, `GetBatchInference`.